Aisha, a freelance contractor, has a personal GitHub account and another for client work. Before letting Claude Code leave bug findings on a client's pull request, she wants to know which account the comment will come from.

With ultrareview, the research preview cloud review started by `/code-review ultra`, Claude Code doesn't post from her machine. It sends the review's session ID to the Anthropic API, which posts the review's stored findings as the comment through the GitHub account connected to Claude. That connected account is the one to check, and `/web-setup` connects her GitHub CLI login to her Claude account.

Posting requires Claude Code v2.1.227 or later, a pull request on `github.com`, and the same claude.ai sign-in as the review itself. It isn't available on third-party providers, or when the environment variable `CLAUDE_CODE_DISABLE_NONESSENTIAL_TRAFFIC` is set.